Delegated permissions are the access model of Claude's Microsoft 365 connector for work and school accounts. Under this model, Claude acts on behalf of each individual user and can access only the data that the user already has permission to view in Microsoft 365. The permissions are read-only by default. Claude can send, create, or update content only if write tools have been enabled.